**Questions developers ask about adding an instruction to a cached Claude conversation**

*I have 25 tokens of new guidance. Can I append them to the system prompt?*

You can, but expect a full cache rewrite. Prompt caching lets a Messages API request read an already processed prompt prefix instead of paying to write it again. On October 20, 2026, Anthropic cached a conversation of about 101,000 tokens on Claude Fable 5.1, Claude Opus 5.5, Claude Sonnet 5.5, and Claude Haiku 5.5, with the 5-minute cache, automatic caching, and a breakpoint on a 20,000-token system prompt. Putting 25 tokens at its end read nothing and wrote all 101,000, exactly as putting them at its front did.

*Where did the same text cost almost nothing?*

A system message placed mid-conversation, or a status line closing the newest user turn, read the full 101,000 tokens and wrote only the added text.

*Does a system message, or a first-time beta header, disturb the cache?*

An October 21, 2026 follow-up used 5,000-token conversations on those four models and 100,000-token ones on all but Claude Fable 5.1, with one-word replies. A system message sent without a beta header read everything the previous request had cached in 15 of 15 trials. Sending a beta header for the first time mid-conversation did so in 54 of 54.

*Is cost the only risk of editing the system prompt?*

No. The October 20 requests each sent an earlier thinking block back and left `prefix_mismatch_behavior` unset, and the API let their failing thinking blocks through, so the edits were accepted. On the Claude API, prefix checks on thinking blocks can answer that same edit with a 400 error on any of the four models.